# Sizing worksheet: two workloads on the advisor tool

With the advisor tool (beta, Claude Messages API), an executor model does the task and consults a stronger advisor model for a plan. Typical advice is 400 to 700 text tokens, or 1,400 to 1,800 tokens once thinking is counted. The table applies that range to two hypothetical workloads.

| | Ticket triage | Repository refactor |
| --- | --- | --- |
| Advisor calls per conversation | 1 | 6 |
| Typical advisor output, thinking included | 1,400 to 1,800 | 8,400 to 10,800 |
| `caching` on the tool definition | Off | On |

**Output.** In both columns the executor writes the final deliverable at its lower rate, which is where the saving comes from.

**Caching row.** The `caching` field caches the advisor's transcript across calls. At two calls or fewer, writing the cache costs more than reading it saves. Break-even sits near three calls, and results improve beyond that. Hold the choice for the entire conversation: flipping it causes cache misses and edits `tools`, which can make the next request fail with a 400 error.

**Ceilings.** The output row shows typical values, not limits. The request's top-level `max_tokens` bounds only executor output, and a task budget on the executor is not drawn down by advisor tokens. The direct cap is `max_tokens` on the advisor tool definition. Managed Agents, which configures the advisor in the agent's `multiagent` block, has no such option.

**Checking estimates against real traffic.** Compare them with the entries in `usage.iterations`. Top-level `input_tokens` exceeds any single prompt, because it sums executor iterations that each re-send the growing conversation, earlier output included.